Hardware-bound credentials with attested issuance form the Advanced tier for service authentication in Anthropic's guide "Zero Trust for AI agents". Under this control, authentication material is bound to hardware identity so that credentials cannot be exfiltrated from a compromised host. Every service-to-service call is rooted in attested hardware, and that includes calls between production services. The guide describes Advanced as aspirational for most organizations and as the baseline for those with high-risk deployments or stringent regulatory requirements.